A site reliability engineer, Amara, is puzzled that calls addressed to `api.example.com` from agent sessions never show up in that host's logs, even though the callers get responses. She wonders whether they are being sent somewhere else.

An agent proxy rule, which decides what happens to a session's matching outbound requests, can do exactly that, and the Claude Compliance API shows which rules were created that way:

```
GET /v1/compliance/activities?activity_types[]=ccr_agent_proxy_rule_created
```

Each `ccr_agent_proxy_rule_created` activity has an optional `route_to_destination_id`, shaped like "apd_01HX...". It names the configured destination that receives the allowed requests instead of the host they name. When the rule reroutes nothing, the field is unset. Amara looks for entries whose `hosts` cover her domain and whose `route_to_destination_id` has a value.